A platform engineer at a streaming startup keeps all infrastructure in Terraform and wants the team's issue-lookup agent defined there too. He has a JSON snippet limiting the agent's GitHub tools and needs its HCL equivalent.

For Claude Managed Agents (beta), the Terraform provider takes this configuration in the `tools` argument of an `anthropic_beta_agent` resource. The MCP toolset, which controls the tools exposed by a Model Context Protocol (MCP) server, is written as a nested object under the key `mcp_toolset`:

```hcl
tools = [
  {
    mcp_toolset = {
      mcp_server_name = "github"
      default_config  = { enabled = false }
      configs = [
        { name = "get_issue", enabled = true },
      ]
    }
  },
]
```

Where the JSON form has `"type": "mcp_toolset"`, the HCL form nests the settings under that key. This example enables only `get_issue`, and `github` must match the name of a server declared on the agent.